**Keys that do not accumulate when Claude Code merges managed sources**

Claude Code v2.1.242 and later has a managed setting, `managedSourcesBehavior`, that governs machines receiving policy from more than one admin source. Under the default, `"first-wins"`, one selected source supplies the policy, and lower sources add only the keys that Claude Code reads from every admin source. Under `"merge"`, every delivered admin source contributes. Several kinds of key nevertheless still come from a single place.

Restriction allowlists are the first kind, and there are exactly six: `availableModels`, `allowedMcpServers`, `allowedProviders`, `strictKnownMarketplaces`, `allowedChannelPlugins` and the `fallbackModel` chain. Each is taken whole from the highest source that sets it, with nothing added from below. After that rule, the machine's own list still limits `allowedProviders`.

A related condition covers `modelOverrides`, which pairs with `availableModels`. The highest source that sets it supplies it, except when a higher source sets `availableModels` without `modelOverrides`. Claude Code then disregards `modelOverrides` in every source.

Two sandbox values, `sandbox.credentials.awsPairs` and `sandbox.ripgrep`, also arrive whole from the highest source that sets them, without lower sources' entries or fields. This treatment requires v2.1.257 or later. Other strings, numbers and Booleans, such as `cleanupPeriodDays` and `model`, likewise take the value of the highest source that sets them.

The last kind is narrower still. Keys including `apiKeyHelper`, `awsAuthRefresh`, `awsCredentialExport`, `gcpAuthRefresh`, `otelHeadersHelper`, `proxyAuthHelper`, `parentSettingsBehavior`, `modelPicker`, `policyHelper`, `permissions.defaultMode` and `customHeadersHelper` are read only from the source that `"first-wins"` would select. When that source leaves one unset, a lower source's value does not fill the gap. `customHeadersHelper` has an exception for a command set in the same source as `forceLoginGatewayUrl`.